**Dashboard's been showing `draining` for our old safeguards bucket all week. Stuck job on Anthropic's end?**

No, that's the expected state. A customer-owned S3 bucket used with Enterprise Frontier Safeguards (EFS, in beta) turns `draining` after the last workspace detaches from it, and time alone never clears that status. Exactly two actions do: attaching the bucket to a workspace again, or deleting its External Storage (Anthropic's record of the bucket) through the Admin API.

Until that delete finishes, leave the bucket in place and leave Anthropic's access to it intact. Not every organization can delete the External Storage. If yours can't, talk to your Anthropic account team before you remove Anthropic's access.